**A tester told me Claude warned them that Anthropic hadn't reviewed our connector when it asked about our embedded website. Are they locked out now? Can that warning be avoided?**

They aren't locked out. For a custom connector (one added to Claude by URL, matching no directory listing), Claude asks the user to allow the origins your MCP App's view embeds, where the feature is available. That request can include a warning that Anthropic hasn't reviewed the connector or the websites. The user can still allow the origins after seeing it.

Users don't get this warning under a Verified listing in the Connectors Directory that allows the origins. In that setup the listing has to allow each origin before the embedded site loads.